**Q: Why am I getting `Marketplace name impersonates an official Anthropic/Claude marketplace` in Claude Code? My name just has an "é" in it.**

The accent is the cause. Claude Code gives that error for any plugin marketplace name containing a non-ASCII character, and also for names that imitate an official marketplace, such as `official-claude-plugins` or `claude-plugins-v2`. The rule reaches existing registrations too: a marketplace already registered under such a name stops loading, and its plugins stop loading with it. Change `name` in `marketplace.json` to one that uses only ASCII letters, digits, `.`, `_`, and `-`, starts with a letter or digit, contains no `..`, and doesn't resemble an official marketplace's name.